**Q: My fallback credit code drops the token after any API error. Saw a 529 about redemption being temporarily unavailable. Step down on that too?**

No. Fallback credit is the Claude Platform beta (header `fallback-credit-2026-07-01`) that bills a retry of a refused request on another model at cache read prices when it carries the refusal's token. Stepping down, meaning moving to a simpler retry, is the response to a 400 error only. In the Python SDK, catch `anthropic.BadRequestError` for that purpose rather than every exception.

A 529 saying that redemption is temporarily unavailable keeps the token, and the SDK retries the request. Dropping the token at that point would give up the credit and put the retry at the normal price.